**Q: Finance wants a monthly number. We expect about 40,000 web searches through the Claude API, some returning a dozen results and some erroring out. What do I tell them?**

Start with the search fee. The Claude API web search tool costs $10 USD per 1,000 searches, so 40,000 successful searches come to $400. The size of the result list has no effect on that line: a search returning twelve results and one returning a single result each count as one use. Searches that fail with an error aren't billed, so errors bring the figure down.

Add a second line for tokens. The search fee is charged on top of token usage, and the content that searches generate is billed at standard token prices for your model.